**Saving `/workspace` before permanently retiring a session**

Files in a self-hosted Claude Managed Agents session's `/workspace` may vanish immediately after you retire the session, as the stack's next check can delete them with no delay. Complete every sandbox stop step and take a copy first, since there is no undo. The action in question is archiving the session. If an administrator paused the agent and the server uses the built-in roles, a non-administrator can't perform it during that pause.